Keeping a lengthy chat within the context window on the Google-managed version of Claude Models on Google Cloud can be left to the Messages API, which replaces older content with a summary at a set token count. This works with Claude Haiku 5.5; Claude Sonnet 4.6, 5, 5.5 and 5.6; Claude Opus 4.6, 4.7, 4.8, 5, 5.5 and 5.6; Claude Mythos 5, 5.1 and 5.2; and Claude Fable 5, 5.1 and 5.2. The capability is called threshold compaction, and on this platform it has beta status.